**Cron schedules in the Sentry triage quickstart**

The cron schedule of a Claude Managed Agents deployment follows wall-clock time, according to the Sentry triage quickstart (`managed-agents/sentry` in `anthropics/claude-quickstarts`). A deployment bundles an agent, environment, vault and first message with a schedule. The expression `0 9 * * 1-5` in `America/New_York` fires at 9:00 AM Eastern regardless of daylight saving time (DST). The DST change days have edge cases: times that don't exist on spring-forward day are skipped, and times that occur twice on fall-back day fire twice. Where that matters, the quickstart advises scheduling outside 1-3 AM local or using UTC.